Halfway through a turn, a greenhouse irrigation agent written in Java got a refusal from Claude, and a backup model finished the reply. The saved turn now holds reasoning and a valve-control tool call from the first model. Does the developer need code to prune them before the next request?

Not in Java. The beta client-side fallback middleware, `BetaRefusalFallbackInterceptor`, cleans up any history turn that has a `fallback` block, which is the marker of a model handover. From the part of the turn before the last `fallback` block, it removes:

- thinking blocks
- `connector_text`
- every `tool_use`
- each `server_tool_use` with no result

It removes the `fallback` blocks as well. The C# and Go SDKs do the same cleanup. The other Claude SDKs do less: Python, TypeScript, and Ruby remove only `fallback` blocks, and PHP adds unanswered `tool_use` blocks on streaming requests.